**Worked case: one parent key, three child organizations, three transparency logs**

A company has a parent organization and three child organizations enrolled in Access Transparency. Each child has its own transparency log (beta), a signed append-only record of access events. An engineer holds a parent-organization-level Compliance Access Key and wants to read all three logs.

Since a request never spans more than one log, the engineer loops over the children and passes `organization_id` each time. The parameter takes the `org_...` tagged ID or the UUID. An organization-level key could skip it, but the parent key cannot.

```bash
curl --fail-with-body -sS \
  "https://api.anthropic.com/v1/compliance/transparency_log/checkpoint?organization_id=$ORG_UUID" \
  -H "x-api-key: $ANTHROPIC_COMPLIANCE_ACCESS_KEY" \
  -H "anthropic-version: 2026-10-21"
```

`ORG_UUID` was copied from the Claude Console's Organization page (`platform.claude.com/settings/organization`). The engineer composes the expected origin, `axt.anthropic.com/<organization UUID>`, from it and ignores the matching `organization_uuid` on the Activity Feed, because the value that ties a checkpoint to an organization must be independent of the API under verification.

The same parameter goes on all six read-only paths below `https://api.anthropic.com/v1/compliance/transparency_log/`:

| Need | Request |
| --- | --- |
| Newest signed checkpoint | `GET /checkpoint` |
| Keys for verifying signatures | `GET /keys` |
| Proof that one event is included | `GET /inclusion` |
| Proof from a held checkpoint to the latest | `GET /consistency` |
| Merkle hashes | `GET /tile/{level}/{index}` |
| Leaf bytes, as an entry bundle | `GET /tile/entries/{index}` |

During the first run, an unset variable leads the engineer to review what produces `400`. A malformed `organization_id` does, and so does omitting it with a parent key. Other causes are an empty or unavailable `anthropic-version`, an unknown or invalid query parameter, and a Compliance API that is not enabled. One more applies to parent-wide keys: the Compliance API is enabled for the organization but not for its parent, and the key covers the whole parent organization.